**Safari and the Zoom Meeting SDK for Web**

Safari has three known limitations with the Zoom Meeting SDK for Web, as listed in the browser-support reference of the Zoom plugin for Claude (`anthropics/knowledge-work-plugins`). It has no virtual background support, it has no tab audio sharing, and sending a screen share is limited to Safari 17+ on macOS Sonoma. The same reference narrows the third limit in its screen sharing recommendations. The SDK offers two views, Client View and Component View, and the version requirement applies to Client View, while Component View works on earlier Safari versions.